**Non-organization plugins and hooks in Claude Desktop SSH sessions**

A plugin that doesn't come from your organization can be installed on the remote machine to make its hooks run in Claude Desktop SSH sessions. This helps because Desktop can omit hooks from the plugin copy it sends to that machine. Two exceptions apply. If your organization relies on the plugin's hook to block actions, ask your administrator to define the hook on the remote machine. If your organization limits hooks, ask your administrator to add the hook to managed settings instead.